**Okay, beginner question. The knowledge work plugins from Anthropic mention things like HubSpot and Snowflake. How does Claude actually get to those tools?**

Through connectors. In the anthropics/knowledge-work-plugins repository, connectors wire Claude to the external tools that a role depends on, such as CRMs, project trackers, data warehouses, design tools and more. They do this via MCP servers, described at modelcontextprotocol.io. Each plugin keeps its tool connections in a file named `.mcp.json`, and you can edit that file to point the plugin at your specific tool stack.